A falling object in a Slack GIF should speed up on the way down and rebound when it lands. Acceleration comes from the `ease_in` easing, the rebound from `bounce_out`, and gravity from adding to the y velocity every frame. Both easing names are passed to `interpolate()`, a function that shapes motion between two values:

```python
from core.easing import interpolate

y = interpolate(start=0, end=400, t=t, easing='ease_in')
```

Anthropic's slack-gif-creator skill, in the anthropics/skills repository, describes this approach as its bounce animation.